**Q: Is there a built-in way to test a Claude Code mod, and are tests mandatory?**

There is a built-in command, and tests are optional. Give your test files names that end in `.test.ts` or `.test.tsx`, keep them in the mod's plugin directory, and run:

```
claude plugin test
```

The command runs files with those two suffixes, so a name like `register.test.ts` fits the pattern. A mod without any test files is still complete, because the always-required files are the manifest `.claude-plugin/plugin.json`, `hooks/hooks.json`, and the hooks module that serves as the entry point.